Each `mcp_tool_use` block that an application sends back holds the MCP connector server's name in `server_name` (Java and PHP: `serverName`; C# and Go: `ServerName`). If Claude Opus 5.6 rejects that name while a conversation is running, this field has to be renamed in every such block, in addition to the rename in `mcp_servers` and `tools`. Making this change edits earlier turns of the conversation, so you might need to drop the failing blocks.